Hannah has inherited an event-networking app from a colleague who left. It embeds Zoom meetings through an old release of a React Native package, and she wonders whether a fresh checkout needs anything beyond the npm install.

The partner-built Zoom plugin in the GitHub repository anthropics/knowledge-work-plugins covers this in the React Native setup guide of its Meeting SDK skill. The package is `@zoom/meetingsdk-react-native`, a wrapper around the native iOS and Android Meeting SDKs. The guide says that for older wrapper versions, meaning those before `6.4.5`, the docs note that manual native SDK placement may be required.

Hannah looks up the wrapper version in the project. If it is earlier than `6.4.5`, she may have to put the native Meeting SDK in place by hand. The wording is "may be required", so it is a possibility to check for and not a certainty.